The Zoom plugin for Claude, a partner-built plugin in the anthropics/knowledge-work-plugins repository, includes a versioning reference for the Zoom Video SDK for macOS. According to that reference, the SDK's changelog details are hosted externally. The package it examined, `zoom-video-sdk-macos-2.5.0.zip`, provides only pointer links to them. The reference files this point under its list of contradictions or drift to watch.